**I export my Claude API key before running Anthropic's orchestration mode example. Do the model's shell commands inherit it?**

The example removes the credentials from each command's environment. It executes the bash tool locally and wraps every command as `env -u ANTHROPIC_API_KEY -u ANTHROPIC_AUTH_TOKEN bash --norc -c <command>`. The two `-u` options unset the credential variables. The `--norc` flag matters as well: it makes bash skip `~/.bashrc`, a file that might export the same credentials again. In Python, the argument list passed to `subprocess.run` is built from these pieces:

```python
without_keys = ["env", "-u", "ANTHROPIC_API_KEY", "-u", "ANTHROPIC_AUTH_TOKEN"]
[*without_keys, "bash", "--norc", "-c", command]
```

This isn't a sandbox, since commands still have the launching process's permissions.